A developer moving a Claude Managed Agents project to a self-hosted sandbox may wonder what is involved for memory stores there. Three identifiers are part of the answer: `memory_sync_deletions`, `memory_sync_interval` and `ANTHROPIC_WORK_SECRET`. They come up specifically for memory stores in the self-hosted case. More generally, Managed Agents treats memory as a resource that has a lifecycle, scoping and a shape of its own.